Permission to admit uncertainty is among the basic strategies for minimizing hallucinations, meaning statements from Claude that are factually wrong or inconsistent with the context it was given. The developer states explicitly in the prompt that "I don't know" is an acceptable reply. This instruction can drastically cut the amount of false information in Claude's output, though it does not remove hallucinations completely, so critical details still need to be validated.